**Q: Listing RBAC roles gives me 20 results. How do I get more per request?**

Set the `limit` query parameter. On the Claude API's List RBAC Roles endpoint (`GET /v1/organizations/rbac_roles`, for Claude Enterprise organizations only), `limit` is optional and controls how many items come back per page. Leaving it out gives you the default of 20, which is what you're seeing. It accepts values from 1 to 1000.

```bash
curl "https://api.anthropic.com/v1/organizations/rbac_roles?limit=1000" \
    -H 'anthropic-version: 2026-10-21' \
    -H "Authorization: Bearer $ANTHROPIC_API_KEY"
```

Since 1000 is the ceiling, check `has_more` in the response to see whether any roles remain beyond the page you received.